Trimming Claude's reasoning to save tokens might look tempting to a developer who is assembling a request with tool results, but the Claude API calls for the opposite. With thinking enabled, the entire thinking block that came with the tool request has to be included exactly as it was received. One piece of that block lets the API check that the thinking is authentic: its cryptographic signature, which must be returned too.